# Decision Guide: Judgment Calls When Writing a Job Post

Several rules in the Job Post Structure Guide depend on circumstances. The guide belongs to the job-post-builder skill in Anthropic's Small Business plugin, and the questions below show how it tells Claude to resolve each case.

**Does a qualification belong under Required or Preferred?**
What We're Looking For is divided into those two lists. For each candidate line, the guide's test is: "Would we reject a strong candidate who didn't have this?"
- If the answer is no, the line moves to Preferred (nice to have), the list for things that would make someone exceptional without being dealbreakers.
- Otherwise it can stay under Required, which is kept tight because every line there acts as a filter.

**Has the user supplied compensation?**
- If so, Compensation + Benefits lists the salary range, equity if applicable, and 3–5 standout benefits.
- If not, that part of the post is left out entirely. Claude is told not to invent a range.

**Does the company have a notable milestone?**
- If it does, one sentence about it goes in About the Company, where the guide says it earns trust. Funding, growth rate and customer names are the examples given.
- Either way, About the Company runs 3–4 brief, honest, specific sentences covering what the business does, who it serves and why that matters, free of buzzwords.

**Is the company's voice clear?**
- If it is, the post matches it. The guide notes that a startup and a regulated enterprise sound different.
- If Claude is unsure, it should either ask the user or infer the voice from existing materials it has found.